File checks for Inference hooks, which let an organization's endpoint allow or deny covered file uploads in claude.ai before Claude stores them, are in beta on Claude Enterprise. They are off by default, so an organization has to switch them on before they take effect. Anthropic stated both conditions in its changelog entry of December 4, 2026.